A Python loop that polls Claude Managed Agents events without the SDK can block forever despite having a timeout set. It happens when the response trickles in: heartbeats, a misbehaving proxy or a wedged chunked-encoding body deliver occasional bytes, and each byte restarts the read timer. Settings like `httpx.Timeout(120)` or `timeout=(5, 60)` apply per chunk, and both `httpx` and `requests` lack a built-in limit on total wall-clock time.